Fatima's parsing library has many tests, but they import private modules and call internal functions directly. Her team has approved moving the library to another language, and she needs some way to compare the old and new versions.

The `code-migration` skill in Anthropic's Claude Code Migration Kit requires a judge before Step 1 begins, meaning something that runs against both old and new code through the public surface. When the existing suite imports internals, as Fatima's does, the skill tells Claude to run `prompts/00b-judge-setup.md` to build a portable parity harness.

The harness has to be validated twice: against the original code and against deliberately broken code. Claude then stops at that prompt's gate, since sign-off gates end workflows in this kit. The skill insists on this stage because a migration without a judge has no exit condition.